**In the attorney brief from claude-for-legal's worker-classification skill, is "what could go wrong" tied to our specific arrangement, or is it only a generic risk list?**

It is tied to the arrangement. The `worker-classification` skill in Anthropic's claude-for-legal employment-legal plugin has Claude prepare this brief for non-lawyer users who have not yet reviewed a classification call with an attorney. Its "what could go wrong" item names the misclassification theory that the proposed arrangement most likely fails on. The same item also carries a prior-audit or settlement overlay if there is one, so an earlier misclassification audit or settlement is put in front of the attorney along with the most likely failure theory.